Over time, a recipe app's backend grew a home-made error router that searches the text of each API error for certain phrases and picks a recovery step. The developer tries Claude with the same OpenAI Python SDK code. Errors still parse, yet the phrase matching misses.

The Claude API's OpenAI SDK compatibility layer, which lets an official OpenAI SDK send requests to Claude models, keeps its error formats consistent with the OpenAI API. The detailed messages inside those errors are not equivalent to OpenAI's, so a phrase the router looks for may not appear.

Error message text from this layer should serve only logging and debugging. The developer should write the message to the log for a person to read and take the string matching out of the control flow. Logging the `x-request-id` response header beside it records the Claude API request ID.